Creating a first project, inviting a teammate, completing a first workflow or connecting an integration can each mark the point where a new user first experiences a product's core value. The metrics-review skill in Anthropic's knowledge-work-plugins repository finds such an event by looking at what retained users did that churned users did not. It sets two conditions: the event strongly predicts long-term retention, and users can reach it in their first session or first few days. The share of new users who get to that moment is what the skill calls activation.